**Q: I thought Claude Code workflows were only for changing code. Could one research how other companies design their APIs?**

Research is one of the common shapes. A dynamic workflow is a script that orchestrates many subagents, and for research it fans out readers across changelogs, issues, and docs, then synthesizes what they found. Claude Code bundles a workflow that does this: run `/deep-research`. When you want something narrower, describe it in a prompt and Claude writes a workflow for it:

```text
use a workflow to research how our three competitors handle rate limiting: read their public docs and recent changelog entries in parallel, then compare the approaches
```

Workflows are available on all paid plans, and on Pro you enable them from the Dynamic workflows row in `/config`.